A developer building a terminal storytelling game in Rust calls Claude for each scene, and players stare at a blank prompt until the whole scene is ready. The game also needs the complete scene afterwards for its save file.

Streaming in the Anthropic Rust SDK (in beta) covers both needs. `client.messages().create_stream(params)` returns events as they arrive, so the game can react while the reply is still being produced. Adding `.accumulate()` before `.await` makes the SDK also build the full message, and `final_message()` hands it over:

```rust
let mut stream = client.messages().create_stream(params).accumulate().await?;
while let Some(event) = stream.try_next().await? {
    if let Some(text) = event.text_delta() {
        print!("{text}");
    }
}
let message = stream.final_message().await?;
```

The developer doesn't have to join the pieces by hand, since `message` is the assembled reply.